**The `timeout` setting on SessionStart hooks in Claude Code cloud sessions**

`timeout` on a hook entry sets, in seconds, how long Claude Code lets a SessionStart `command` hook run in a cloud session on an Anthropic-hosted environment. When the entry has no `timeout`, Claude Code cancels the hook after 600 seconds. One exception applies: Claude Code doesn't enforce the timeout on a hook that you run with `async: true`.